"I filled in the link you sent me this morning, so why isn't it working?" asks Karim, a sales operations analyst who submitted a HubSpot credential for Claude to use in Slack. His admin, Beth, had assumed that the submission finished the job.

In Claude Tag, a connector gives Claude its own credential for a tool. When a teammate submits that credential through a setup link, it waits for an admin. It sits on the **Requests** tab of **Notifications** or **Home** in admin settings, marked **Approval needed**, and stays there until an admin reviews and approves it.

Beth goes to `https://claude.ai/admin-settings/notifications?tab=requests`, finds Karim's submission, reviews it, and approves it. To confirm the result, she can check the connector's page, where the **Access from** table lists each credential with the hosts it's sent to.